"The token still had half a minute on it, so why did the request fail?" asks a developer whose ski-resort concierge app errored during a network problem. The app reaches the Claude API through Workload Identity Federation, where the Anthropic SDK exchanges an identity provider's JWT for a short-lived access token and caches it.

The SDK doesn't use that cached token down to its last second. At expiry minus 30 seconds it performs a mandatory refresh. If this exchange fails, the result is an error, because the cached token is too close to expiry to be safe.

An earlier advisory refresh, at expiry minus 120 seconds, is more forgiving: when the token endpoint is unreachable, the SDK keeps serving the cached token. The concierge app should be ready for an error when the exchange still fails at the 30-second mark.